Retry handling for the Claude Admin API's IP allowlist endpoints (beta) differs by error. For 409 `ip_allowlist_busy`, another change to the organization was in progress, so wait a few seconds and resend. For 409 `ip_allowlist_version_mismatch`, read the list again, reapply your change and send the result. For 429, wait for the time in the `retry-after` header. Each organization gets 300 reads and 60 writes per minute, counted apart from other Admin API endpoints, and a write that changes nothing still counts.